**Glossary: terms on the Claude Opus 4.7 specification sheet**

**Adaptive thinking.** A thinking mode in which the model decides how much to think, steered by effort. Claude Opus 4.7 uses it.

**Context window.** The model's token capacity, which is 1M tokens for Claude Opus 4.7.

**Default effort.** The value that the effort parameter takes by default on the Claude API. For Claude Opus 4.7 it is `high`.

**Extended thinking.** The manual mode of earlier models, controlled through `budget_tokens`. It is a different mode from adaptive thinking.

**Input and output types.** Claude Opus 4.7 accepts text and images and returns text.

**Max output.** The output ceiling on the synchronous Messages API, which is 128K tokens for Claude Opus 4.7.

**Max output (Batch API, beta).** A higher ceiling of 300K output tokens. It applies on the Message Batches API and needs the `output-300k-2026-03-24` beta header. Besides Claude Opus 4.7, the supported models are Claude Opus 4.6, Claude Opus 4.8, Claude Opus 5, Claude Opus 5.5, Claude Sonnet 4.6, Claude Sonnet 5, Claude Sonnet 5.5 and Claude Haiku 5.5.

**Tokenizer.** The component that divides text into tokens. The current Claude tokenizer arrived with Claude Opus 4.7. On it, 1M tokens corresponds to roughly 555k words or 2.5M Unicode characters. Models that predate Claude Opus 4.7 fit about 750k words into the same 1M tokens, so a word-based estimate made for an older model overstates how much text a Claude Opus 4.7 context window holds.